A ranked carousel of holiday homes, showing names, locations, prices, review scores, bedroom counts and pet policies, is the result a traveler gets after telling Claude a destination, travel dates, guest count, budget and must-have features. This is how the Novasol plugin returns matches, as described in its Claude marketplace listing.